**Following one memory through time**

A memory store in Claude Managed Agents (beta) can hold many documents, and sometimes only one document's history matters. That history is the series of snapshots, or memory versions, recorded each time the document was created, modified or deleted. The list begins at the most recent snapshot, so reading it in chronological order means working from the end backward. To obtain it, send `GET /v1/memory_stores/{memory_store_id}/memory_versions` and pass the document's ID in the `memory_id` filter. This operation is named ListMemoryVersions and uses the `agent-memory-2026-07-22` beta header.